**Which telemetry stack does claude-code-monitoring-guide use, and where's the config?**

Prometheus and OpenTelemetry. The Claude Code ROI Measurement Guide, kept in the GitHub repository anthropics/claude-code-monitoring-guide, includes a complete configuration for the two as its telemetry setup. The Docker Compose and metrics collection setup is spread over three files:

- `docker-compose.yml`
- `prometheus.yml`
- `otel-collector-config.yaml`

Telemetry setup is one part of the guide's walkthrough for measuring the return on investment (ROI) of Claude Code. For detailed setup instructions, the README points readers to the complete implementation guide, `claude_code_roi_full.md`.